Workload Identity Federation has a specific job in Claude Platform OAuth (beta): a product's back end can use it to authenticate the requests that it sends to `auth.claude.com`. The back end presents a token issued by the developer's identity provider. The provider can be any OpenID Connect issuer, and guides exist for common identity providers. Linked billing, the feature through which customers pay for a product's Claude usage, requires an identity provider that issues tokens to the back end.